**Which Python calls kick off a rubric-graded job in Claude Managed Agents? Does creating the session also create the agent?**

The agent and environment are created separately and must already exist. From there it takes two calls: create the session, then send it a `user.define_outcome` event describing the target result.

```python
session = client.beta.sessions.create(
    agent=agent.id,
    environment_id=environment.id,
    title="Financial analysis on Costco",
)

client.beta.sessions.events.send(
    session_id=session.id,
    events=[{
        "type": "user.define_outcome",
        "description": "Build a DCF model for Costco in .xlsx",
        "rubric": {"type": "text", "content": RUBRIC},
        "max_iterations": 5,
    }],
)
```

Here `client` is an `Anthropic()` instance, and `RUBRIC` is a markdown string holding the scoring criteria. Claude Managed Agents is in beta under the header `managed-agents-2026-04-01`.